Setting an installation level plugin by plugin within a marketplace became possible in Claude Desktop v20.3155.1 on 2026-12-24. At that release, Claude Code in a terminal didn't yet read these entries, and putting the value in a Claude apps gateway's `gateway.yaml` stopped the gateway from starting. Devices on an older version keep their existing plugins but add none from the entry, so updating every device comes first. The levels go in `plugins`, with `*` for the plugins not named. The entry, in `allowedPluginMarketplaces`, sets `installationPreference` to `by_plugin`.